The Clarivate IPOne CompuMark Trademark MCP server is the service behind the Clarivate IPOne CompuMark Trademarks plugin in the Claude marketplace. Its listing states that it "helps teams search, review, and validate trademarks faster across global trademark registers." The three activities named there are searching, reviewing and validating, and the claim of greater speed is the listing's own.